**`Not published: that file is on a network share` in Claude Code**

This message appears in the result of the Artifact tool, which Claude uses to publish an artifact from a file. It means the file's path names a network host. On Windows, the trigger is a `\\server\share` path that isn't under a mapped network drive passed at launch with `--add-dir`. On macOS or Linux, the trigger is an automount path such as `/net/<host>/page.html`. The full text reads:

```text
Not published: that file is on a network share. Publish a file from this session's folders instead.
```